**I'm building a React Native app and want users to join a Zoom meeting from inside it. Is there a basic pattern I can start from?**

Yes. The Zoom plugin, a partner-built Claude plugin in the anthropics/knowledge-work-plugins GitHub repository, includes a React Native example for the Zoom Meeting SDK called "Join Meeting Pattern". It has three steps. First, import `useZoom` from `@zoom/meetingsdk-react-native`. Next, call it with `const zoom = useZoom();` to get the SDK object. Finally, await `zoom.joinMeeting` with the meeting details:

```tsx
import { useZoom } from '@zoom/meetingsdk-react-native';

const zoom = useZoom();

await zoom.joinMeeting({
  userName: 'participant-name',
  meetingNumber: '123456789',
  password: 'meeting-password',
  userType: 1,
});
```

Swap the sample name, meeting number and password for your own values.